**Q: I thought Evoke Security only watched agents like Claude Code. Does it see regular Claude chats?**

It reaches further than that. Evoke Security provides runtime threat detection and response for AI agents, covering Claude Code and Cowork, and its Claude Compliance API integration extends that coverage to the Claude Enterprise conversation layer. Chats, files, projects, and activity events are joined with endpoint telemetry inside Evoke's detection and response platform.

The Compliance API is how security platforms access Claude activity data. To use it on Claude Enterprise, your Primary Owner enables it from Organization settings > API, which no other role can do. An access key is then created on the same page, and you connect your instance by following the Evoke Security setup guide.